**Return types when creating, reading or changing an organization webhook endpoint**

Reading an organization webhook endpoint (GET /v1/organizations/webhooks/{webhook_endpoint_id}) or changing it (POST to that same path) gives a `BetaOrganizationWebhookEndpoint` in Anthropic's Python SDK. Creating one, with POST /v1/organizations/webhooks, gives a type with "New" in its name: `BetaNewOrganizationWebhookEndpoint`. The beta methods involved are `retrieve(webhook_endpoint_id)`, `update(webhook_endpoint_id, **params)` and `create(**params)`, all on `client.beta.organization.webhooks`. Below, `client` is the SDK client and the dictionaries hold request parameters.

```python
webhooks = client.beta.organization.webhooks
webhooks.create(**create_params)                       # BetaNewOrganizationWebhookEndpoint
webhooks.retrieve(webhook_endpoint_id)                 # BetaOrganizationWebhookEndpoint
webhooks.update(webhook_endpoint_id, **update_params)  # BetaOrganizationWebhookEndpoint
```